**How long an MCP migration can be planned for**

Dmitri budgets engineering time for a product with a Model Context Protocol (MCP) server. A capability that it uses has been marked for retirement, and finance asks how soon it could vanish from the specification.

The answer comes from the minimum deprecation window in the MCP feature lifecycle policy. This is the number of months, at least twelve, that the feature must remain Deprecated, and the deprecation Specification Enhancement Proposal (SEP) specifies it. The earliest removal is the first specification revision released as Current on or after the window elapses, so it is tied to a release.

One exception belongs in Dmitri's plan. Expedited removal can shorten the twelve-month minimum for an active security risk with no in-place mitigation. It needs Core Maintainer approval and must still leave at least ninety days between deprecation and earliest removal.